**Q: I want several versions of a product description from Claude. Do I need to list every style I want up front, like "one formal, one casual"?**

Not if you use the orchestrator-workers pattern. One central LLM, the orchestrator, reads the request and decides at runtime which subtasks are worth doing, then hands each one to a worker LLM. The breakdown follows the specific input instead of a list fixed in your code.

The Claude Cookbook recipe "Orchestrator workers," a Python example published December 19, 2024, demonstrated this with a water bottle. Its run produced several pieces of marketing copy, including a technical specification sheet, a lifestyle-emotional pitch and a benefit-practical pitch. Each targeted a different audience and context, and the developer had not defined those variations beforehand.